**Which Claude Tag API field restricts a credential to certain HTTP methods, or points it at a port other than 443?**

The API has no such fields. A credential that you add through the Claude Tag API applies to HTTPS requests on port 443 and to any method. A limit on HTTP methods, another port, and extra JWT claims are all examples of settings that this API doesn't have.

A Bundle credential can still carry one of them, and it's then read-only to the API, even when its type is one that the API can add, like `bearer`. You can read it, but updating or deleting it returns `400` with `credential_read_only`, so changes happen in claude.ai. The API is in beta and available only to Claude Enterprise organizations.